Twelve pre-built plugins adapt Claude to legal practice areas, with coverage that runs from Litigation, IP, AI Governance, and Regulatory work to Product, Privacy, Employment, Corporate, and Commercial work. Legal teams can find these 12 practice-area plugins presented in Anthropic's deployment guide for the legal industry, which the company announced in an article dated May 15, 2026.